A `compliance_local_session` is the object type that the Claude Compliance API returns from `GET /v1/compliance/apps/sessions/local`; each item has `type` set to `"compliance_local_session"`. Its `id` is prefixed `clls_` and is unique within the parent organization. That identifier should be handled as an opaque string, since its format may change without notice. The `organization_uuid` field gives the UUID of the child organization that the session belongs to. The `workspace_id` field is prefixed `wrkspc_` and is null for a session not attributed to a workspace.